Totals produced from a join of two exports with different date ranges hold only for the days both exports cover, so the reader needs to see that overlapping window stated outright. For that reason Claude is instructed to report it explicitly no matter which remedy is taken. The remedies number two, and the user decides between them: restrict the join to the overlap, or hold off until the next export arrives and run it again. These instructions come from the data-consolidate skill in Claude for Manufacturing, for its Class 7, "Date-window mismatch".